**Banking data in Claude without switching tools**

Bringing banking data into Claude workflows without switching tools is the stated purpose of one connector in the Claude marketplace. It was made for a specific audience, the customers of a single bank, and its listing calls it purpose-built for them. That bank is Grasshopper Bank, and the connector is the Grasshopper Bank MCP server, the component that connects Claude to those customers' banking data.